Custom connectors in Claude require the remote MCP (Model Context Protocol) server to be reachable on port 443, the standard HTTPS port. Claude can't connect to a URL that specifies a different port. An address such as `https://example.com:8443/mcp` therefore fails, because it names port 8443 instead of relying on the standard one.